A biostatistician has used Claude to locate a clinical dataset on a neurodegenerative disease. He wonders whether reaching the data through an assistant shifts the duty to follow the rules attached to it onto someone else.

It does not. He found the dataset with the Synapse.org plugin for Claude, which provides search and metadata tools for Synapse scientific data, and the plugin's listing in the Claude marketplace states: "You remain responsible for compliance with any data use restrictions and Synapse Terms of Service." The statement covers two things. One is any data use restriction that applies, and the other is Synapse's Terms of Service. In both cases the responsibility stays with the user.

The listing links the Terms of Service at https://www.synapse.org/TrustCenter:TermsOfService. He can read them there and check whether any data use restrictions apply before he works with the dataset.